A Claude Code cloud session can fail to reach a host that is missing from its cloud environment's allowlist while some other outbound activity still succeeds. The allowlist filters traffic that goes through the session's network, and two kinds of traffic have channels of their own. Those two are GitHub operations and MCP connector traffic.